**Q: How long will Claude for M365 wait on Office before it times out? Is it one number for everything?**

No, the wait limit in Claude for M365 depends on the kind of step:

- A step where Claude runs code has a wait of 90 seconds.
- Other steps, such as writing cells, have a wait of 5 minutes on the desktop and 2 minutes on the web.
- A Word text edit has a wait of 30 seconds.

A heavy step or edit can time out at these limits. The timeout ends only Claude's wait, and Office continues running the step it already started. Let Office respond, save, and then ask for a smaller step.